**Quality checklist for Intake & Assessment**

The Quality Checks list in the Prior Authorization Review skill (anthropics/healthcare) sets nine conditions to meet before completing Subskill 1, Intake & Assessment:

- Request ID generated
- Provider credentials verified
- ICD-10 codes validated with details
- CPT/HCPCS codes validated via CMS Fee Schedule
- Coverage policy identified (or documented as not found)
- All policy criteria evaluated
- Recommendation generated
- Assessment file created with valid JSON
- Audit justification document created with all citations and evidence